Some reasons to quote a job never appear in a plant's data: how the plant gets on with this customer, why a marginal job might be strategically worth taking, or what was said at a trade show a month ago. A tool working only from the data cannot weigh any of them. That gap is why Claude, when running the `customer-inquiry-intake` skill of the Claude for Manufacturing plugin, is told to offer `no_bid` as a recommendation and never to assert it as a decision.